**Recurrence result in `ncr-writeup`: just a yes/no flag, right?**

No. The `ncr-writeup` skill, which writes nonconformance reports in Anthropic's Claude for Manufacturing plugin, defines three distinct outcomes and says that they must not be collapsed. CAPA in the value names refers to a corrective and preventive action.

- `first_occurrence` means the search was run and nothing was found.
- `recurrence_prior_capa_held` means it happened before, the fix worked, and this is something new.
- `recurrence_prior_capa_failed` means it happened before and the fix did not hold.

A simple yes would merge the last two and lose whether the earlier fix held. The skill also keeps a separate value, `no_searchable_history`, for cases where there is no quality document library or it holds nothing for the part.